`client.beta.sessions` is the namespace in Anthropic's Python SDK for working with Claude Managed Agents sessions, and four of its methods manage sessions that already exist. Three of them, `retrieve`, `delete` and `archive`, act on one session identified by `session_id`. The fourth, `list`, returns sessions and can be called with no arguments. All of them sit under `beta`.

```python
session = client.beta.sessions.retrieve(session_id="sesn_011CZxAbc123Def456")
sessions = client.beta.sessions.list()
client.beta.sessions.delete(session_id="sesn_011CZxAbc123Def456")
client.beta.sessions.archive(session_id="sesn_011CZxAbc123Def456")
```